**A slot stays occupied beyond the idle limit**

In a Claude Code self-hosted environment (Team and Enterprise plans, public beta), a session can hold its runner slot longer than the idle timeout you configured. This happens for as long as the runner doesn't count it as idle, such as when its turn has ended, it isn't waiting on its user, and a background task is still running. The idle timeout, `--release-idle-session-min`, doesn't free that slot. Covering these sessions takes a second flag on the runner, `--kill-session-after-min`.